**Pre-launch checklist for the Claude Managed Agents session event stream**

Confirm these four items before building on the session event stream, the channel through which an application follows a Claude Managed Agents session.

☐ **Release status.** The feature is in beta. Its beta header is `managed-agents-2026-04-01`.

☐ **Platform.** Beta availability covers four platforms:
- Claude API
- Amazon Bedrock
- Claude Platform on AWS
- Claude Models on Google Cloud (Anthropic managed)

☐ **Model ID.** The model has to be one of the twenty supported IDs. Compare the string character by character, because two of them end in a date suffix.
- `claude-fable-5-2`, `claude-fable-5-1`, `claude-fable-5`
- `claude-mythos-5-2`, `claude-mythos-5-1`, `claude-mythos-5`, `claude-mythos-preview`
- `claude-opus-5-6`, `claude-opus-5-5`, `claude-opus-5`, `claude-opus-4-8`, `claude-opus-4-7`, `claude-opus-4-6`, `claude-opus-4-5-20251101`
- `claude-sonnet-5-6`, `claude-sonnet-5-5`, `claude-sonnet-5`, `claude-sonnet-4-6`
- `claude-haiku-5-5`, `claude-haiku-4-5-20251001`

☐ **Data retention.** Zero Data Retention (ZDR) does not cover this feature. There is one exception: self-hosted Managed Agents under Legacy ZDR. Sessions are stateful resources, and a session's transcript stays in place until you delete it. Closing a stream or letting the agent finish its work is not a deletion, so a project that wants old transcripts removed has to delete them itself.

As a sample pass through the list, a team that plans to run `claude-sonnet-5-5` on Amazon Bedrock clears the platform and model items, notes that it is adopting a beta feature, and records that its transcripts will persist until someone on the team deletes them.